**Review trust and command output in the Claude Code VS Code extension, 2.1.329**

Review trust, in the Claude Code VS Code extension, brings the trust prompt back without reloading the window. It sits in a line above the message box that appears after the prompt is declined, added in version 2.1.329 (November 19, 2026). The release also changed command output in VS Code to show hidden characters and control sequences other than plain colors as symbols. As a result, Persian, Khmer, Lao, Sinhala and Malayalam text can look broken or out of order.